**Q: I figured a `PreCompact` hook that never answers would hold off compaction in my Claude Agent SDK session. Mine timed out and compaction wasn't blocked. Is that a bug?**

That is the default behavior. When a `PreCompact` callback exceeds its timeout, Claude Code logs the failure and continues. Timed-out `Notification` and `PostModelSwitch` callbacks get the same treatment. To block compaction when a `PreCompact` callback times out, set `onFailure: "block"`. If the real problem is that the callback needs longer to finish, set a higher `timeout`, in seconds, on its `HookMatcher`. Not every pre-action event is this lenient: a `PreToolUse` timeout blocks the tool call, and a `PreModelSwitch` timeout blocks the model switch.